Amara runs product for an online booking service. Her research turned up a complaint about rescheduling, and her director asks how big the problem really is.

For opportunity sizing, meaning estimating how much a finding is worth addressing, the synthesize-research skill in Anthropic's product-management plugin estimates four things for each research finding or opportunity area:

- **Addressable users**: how many users could benefit, estimated from product analytics, survey data or market data.
- **Frequency**: how often affected users meet the issue (daily, weekly, monthly or one-time).
- **Severity**: how much it affects them when it occurs (blocker, significant friction or minor annoyance).
- **Willingness to pay**: whether addressing it would drive upgrades, retention or new customer acquisition.

Amara can answer her director by estimating all four for the rescheduling complaint, and repeat the exercise for each other finding.